# One price, two documents: how a path A line is presented

In the quote-build skill of the Claude for Manufacturing plugin, a path A line is one quoted from text specifications with no drawing. A line qualifies when the intake form line's `geometry_path` is `A`, when its geometry estimate's `geometry_path` is `A`, or when that estimate's `origin` is `built_from_text`. Every dimension was read from text and no tolerance came from a drawing, so the price is a rough order of magnitude (ROM) and never a firm quote. The internal sheet and the customer document both say so, each in its own words.

| | Internal sheet | Customer document |
|---|---|---|
| Placement | First line inside the sheet's delimiters | Inside `=== CUSTOMER QUOTE — SENDABLE ===` |
| Label | ROM | Titled **Budgetary estimate**, not quotation |
| Estimating detail | The hours ladder runs as usual and every hour is labelled | None |

The internal line reads: "ROM — rough order of magnitude. Path A: text specs, no drawing. Not a firm quote and not releasable as one."

Among the customer document's assumptions stands this wording: "This is a budgetary estimate based on the written specifications you provided, for planning only. It is not an offer; we will send a firm quotation on receipt of a released drawing."

The two differ most in what they reveal about method. The hours ladder, which ranks the sources of machine hours in four rungs, is fully visible on the internal sheet. The customer document omits "ROM", "rough order of magnitude", text specs, path, model, hours and basis. If any of those terms appears in the sendable block, the skill's outbound check rejects it as it would any other basis label.